Getting the callback back to the device that began the sign-in takes a different address for each app type in the Sign in with Claude beta. On mobile, an HTTPS address of the app's own that launches the app does the job, and the server at that address acts as a fallback: if a browser opens it, the server throws away the authorization code and sends the user to an error page. Desktop and command-line tools can receive the callback at a local redirect URI, and someone using a CLI through SSH forwards the port of that URI.